**Which Claude plans can buy usage bundles?**

*I assumed the discounted prepaid credit packs were only for business accounts. I'm an individual subscriber on Pro. Am I out of luck?*

You can buy them. Claude usage bundles, which are usage credits purchased in advance at a discount of up to 30%, are available on four plans: Pro, Max, Ultra, and Team. The first three are individual subscriptions, so your Pro plan qualifies just as Max or Ultra would. On a Team plan, Owners and Primary Owners can make the purchase. Whichever of these four plans you have, usage credits need to be enabled on the account before you can buy a bundle.